**My code calls an outside service that needs a key. Can a Claude Code cloud session use that key without it sitting inside the sandbox?**

In an Anthropic-hosted environment it can, through network secrets. A network secret is a key that you add to a cloud environment, the saved configuration a cloud session runs in. The key is stored outside the sandbox. When the session sends a matching request, the key is attached after that request has left the session.

One exception matters if your organization runs sessions on its own infrastructure: a self-hosted environment doesn't have network secrets.